**Why does one Anthropic Java SDK dependency bring in others?**

*I only added `anthropic-java` to call the Claude API, yet I see two more Anthropic artifacts. What is actually inside the one I added?*

The `anthropic-java` artifact has no logic of its own. The Anthropic Java SDK consists of three artifacts: `anthropic-java-core`, `anthropic-java-client-okhttp` and `anthropic-java`. The last one depends on the other two and exposes the APIs of both, which explains what you're seeing.

The split lets you replace the SDK's default HTTP client without pulling in unnecessary dependencies. The core logic sits in `anthropic-java-core`, which does not depend on OkHttp, while the OkHttp dependency belongs to `anthropic-java-client-okhttp`. To bring your own HTTP client, you replace `anthropic-java` with `anthropic-java-core`.